**Q: How do I write the memory for my Claude Cowork project? I want it to know what we decided last week.**

Project memory isn't something you write. It is what Claude learns from the conversations you have inside the project, and it builds up over time as you work there. The practical step is to hold the relevant conversations within the project. Each one adds to what Claude knows about that stream of work, so the next task opens with things like the client's situation, last week's decisions and the items still open already in hand. For directions you do want to write yourself, use the project's instructions, which are one of the parts you set up.